**Code review: summarizing threat model changes from the Claude Compliance API**

The Python function under review takes one item from the `data` array of `GET /v1/compliance/activities` and describes a change to a knowledge document in a Claude Security scan project.

```python
def describe(a):
    if a["type"] == "claude_security_knowledge_document_updated":
        if a["updated_fields"] == []:
            return "no change"
        return f"changed {a['updated_fields']}"
    if a["type"] == "claude_security_knowledge_document_version_restored":
        return f"went back to {a['memory_version_id']}"
```

**Update branch.** A `ClaudeSecurityKnowledgeDocumentUpdated` record means that a document, such as the threat model, was changed. Returning "no change" is wrong: `updated_fields` is absent or empty only because the event did not record which parts changed. Direct indexing also fails when the optional array is missing. When it is filled, it contains "content" (the text) or "name".

**Restore branch.** The function prints the wrong version. A `ClaudeSecurityKnowledgeDocumentVersionRestored` record means that an earlier version was written back as the newest one. The earlier version is `restored_from_memory_version_id`. `memory_version_id` is the new version that resulted, and in rare cases it is absent because no identifier is available.

**Context.** Both records carry `actor`, `memory_id`, `scan_project_id` and `workspace_id`, and the update record may also carry `memory_version_id`. The summary should at least name the document.

```python
def describe(a):
    kind = a.get("type")
    if kind == "claude_security_knowledge_document_updated":
        parts = a.get("updated_fields") or "unrecorded parts"
        return f"{a['memory_id']}: changed {parts}"
    if kind == "claude_security_knowledge_document_version_restored":
        old = a["restored_from_memory_version_id"]
        new = a.get("memory_version_id") or "unknown version"
        return f"{a['memory_id']}: restored {old} as {new}"
```